**Choosing a single credential for the Ruby client**

Previously, the Anthropic Ruby SDK resolved most credential conflicts itself: the key won when present, the token was sent otherwise, and only the pair `credentials:` and `config:` caused an error. The release for Claude API version `2026-10-21` makes the caller choose. Pass the one you want sent, and neither the environment nor a profile on disk is used as a fallback:

```ruby
Anthropic::Client.new(api_key: api_key)
```

Unused arguments may be `nil`. Platform clients follow separate rules. Any two non-`nil` values among `api_key:`, `auth_token:`, `credentials:`, and `config:` raise `ArgumentError`.